Waiting on Claude Cowork for a one-off question that chat would have answered in five seconds is one way to pick the wrong Claude workspace. A more frequent error runs in the other direction: people use chat for everything, so they never feel what Claude Cowork can change. Anthropic's Austin Lau identified both errors in his June 3, 2026 article and called the chat-for-everything habit the most common mistake.